Ten problems together accounted for only 10% of the spend in a 20-problem WideSearch run that Anthropic measured, while just two others accounted for 43%. Spend can concentrate this way without any task failing. A median task says little about the few costly problems that drive such a bill, so a fair comparison of Claude models looks at the tail: the hardest tenth of the tasks in your own workload.